A platform engineer keeps an internal wiki table of the Claude features that product teams use, with columns for model coverage and data-handling eligibility. A new row is needed for the setting that trades response thoroughness for token efficiency. That setting is the effort parameter, set with `output_config.effort` in the Messages API. For model coverage, the entry reads "select models": effort is not offered on every Claude model, and supported ones include Claude Opus 5.6, Claude Sonnet 5.6 and Claude Haiku 5.5. For eligibility, effort qualifies for zero data retention (ZDR) and for HIPAA readiness. The ZDR cell needs a footnote, since restrictions apply to Covered Models.